Readers of a notification letter from Anthropic's Prior Authorization Review Skill are warned of three limits before they reach anything else. The coverage policies behind the review reflect Medicare LCDs/NCDs only. Payer-specific policies were not applied if the review concerns a commercial or Medicare Advantage plan. All decisions need human clinical review before finalization. The Decision & Notification subskill makes this warning mandatory for every letter, placed prominently at the top under the heading "AI-ASSISTED DRAFT - REVIEW REQUIRED".